The context window of Claude Haiku 5.5 holds 1M tokens, five times the 200k tokens of Claude Haiku 4.5. Its output ceiling doubled as well: a response can run to 128k tokens, where Claude Haiku 4.5 stopped at 64k. No code change is needed to get the larger limits. Filling the bigger window has a cost, because long prompts on Claude Haiku 5.5 are billed at higher prices under long context pricing.